**Change review: "Reduce tools on the support triage agent"**

*Submitted change.* Risk detection in Claude Managed Agents marked one session of our support triage agent as high-risk, because the agent followed instructions hidden in a ticket. I clicked **Open agent** and turned off the tools that the agent doesn't need. Requesting approval to close.

*Reviewer comments.*

1. **The edit is right.** Turning off unneeded tools is the fix for this case. Making the change by hand through **Open agent** is one of two routes. The other is to send the prompt under **Fix with Claude Code** to Claude Code.

2. **Blocking: existing sessions aren't covered.** A session holds on to the tools that it had when it started, so the sessions created before your edit still have the tools you turned off. Go through each of the agent's sessions and either update its tools or archive it.

3. **Blocking: order of operations.** Some of those sessions may be running. Interrupt those first, and only then update or archive.

4. **Caution on archiving.** Please say which sessions you plan to archive. An archive can't be reversed, and the session can lose its files.

5. **Blocking: pinned versions.** Any coordinator or client that pins the agent's old version needs an update too. List the ones you find and confirm that each has been changed.

*Status.* Changes requested. Approval follows once items 2, 3 and 5 are done.